**Q: How can I tell whether my task is a good candidate for splitting into parallel Claude requests?**

Check whether the complex task can be broken down into independent sub-problems. If so, a parallelization workflow works well: you split the task, run the sub-tasks simultaneously, and aggregate the results in a final step. Three situations are worth looking for. You may be asking Claude to consider multiple options, to perform several types of analysis, or to handle different aspects of the same problem simultaneously. Choosing a material for a part fits the first case, since suitability for metal, polymer, or ceramic can each be evaluated in its own request.